# How Anthropic's access to your S3 bucket appears in AWS CloudTrail

Enterprise Frontier Safeguards (EFS), a beta offering, can use customer-owned storage, meaning a bucket that your organization runs. When that bucket is on Amazon S3, Anthropic reaches it by assuming IAM roles in your AWS account, and AWS CloudTrail logs every one of those assumptions in your account.

## Finding the records

The records appear in CloudTrail **Event history**, in the `us-east-2` region. Because **Event history** displays a single AWS region at a time, a view set to another region won't show them. They remain available for 90 days, and no setup is needed to get them.

## Reading a record

A record includes a source identity, a value that names the kind of work Anthropic is doing. All later calls in the same session carry that source identity as well.

## What is absent

Object-level activity is a separate category. Reading, writing, or deleting an object is an Amazon S3 data event, and **Event history** leaves those out. CloudTrail records them once you turn on data event logging for the bucket, and AWS bills for that logging.

## Refusals that are normal

Two Anthropic checks produce refused requests on purpose: **Test setup** and the daily check, which runs once a day on each bucket that a workspace uses or that shows as **Draining**. Both send requests in which the external ID or the source identity is wrong or missing. Your roles are required to turn these down, so such refusals are expected.

One pattern does call for attention. When a role refuses a request that carries your external ID along with a source identity that the role accepts, the refusal is unexpected, and an AWS organization policy might be blocking Anthropic.